**The Remote Control confirmation in Claude Code 2.1.281**

The Remote Control confirmation is a prompt with options that Claude Code shows in the terminal. Version 2.1.281, dated September 23, 2026, improved how it handled window focus. After the terminal window regained focus, the confirmation's options were briefly inactive again. The purpose was to make sure that a key pressed while switching back to the terminal could not answer the confirmation.